Applications that start receiving 403 responses after an edit to the Claude IP allowlist may be calling from an address that was left off, and the fix is to add it. Such errors might not appear right away. An update saved through the beta IP allowlist Admin API, even one that removes ranges, has a delay of up to 15 minutes, longer for certain Claude Enterprise connections.